Having inherited a nonprofit's Terraform repository, volunteer administrator Leilani finds a skill that nobody remembers adding. She wants to know whether a colleague wrote it or whether it came from somewhere else.

The `anthropic_skill` data source of the Anthropic Terraform provider (`anthropics/anthropic`, in public beta) reads a skill and reports its origin. Its read-only `source` attribute is a nested object, and the String `type` inside it says where the Skill comes from. Four values are possible. `"custom"` means that the platform user authored it and that it is private to their workspace. `"anthropic"` marks a Skill published by Anthropic, which is shared and read-only. `"anthropic_example"` is an Anthropic-published sample Skill, and `"plugin"` means that the Skill was resolved from an installed plugin. Because `source` is an object, Leilani reads the nested field:

```hcl
output "skill_origin" {
  value = data.anthropic_skill.unknown.source.type
}
```